"[Retiring] Intuit QuickBooks" is a plugin listing in the Claude marketplace for a connector that brings QuickBooks into Claude. As the bracketed label in its name signals, the connector is retiring. Its retirement has two dates: it leaves the directory on Dec 22, 2026, and it stops working in January 2027.